**Q: I assumed a fresh Claude Code session starts with an empty context until I send a message. Is that right?**

It isn't. By the time you type your first prompt, Claude Code has already put several things into the context window:

- the system prompt
- environment info
- CLAUDE.md files, such as `~/.claude/CLAUDE.md` and the project CLAUDE.md
- auto memory (`MEMORY.md`)
- MCP tool names
- skill descriptions

AGENTS.md files can load in place of CLAUDE.md. Your own configuration can add to this starting load too, for example an output style or text passed with `--append-system-prompt`. How many tokens the startup content takes varies with things like the size of your CLAUDE.md and which MCP servers you use.